**Worked Example: An Advisor Tool Request in Go**

A developer has a Go service that calls `claude-sonnet-5-6` on the Claude API and wants to add the advisor tool, a beta feature, with `claude-opus-5-6` as the advisor. Two roles are involved. The executor is the model named at the top level of the request, and the advisor is the model named inside the tool definition.

```go
response, err := client.Beta.Messages.New(ctx, anthropic.BetaMessageNewParams{
    Model:     "claude-sonnet-5-6", // executor
    MaxTokens: 4096,
    Tools: []anthropic.BetaToolUnionParam{
        {OfAdvisorTool20260301: &anthropic.BetaAdvisorTool20260301Param{
            Model: "claude-opus-5-6", // advisor
        }},
    },
    Messages: []anthropic.BetaMessageParam{ /* ... */ },
    Betas:    []anthropic.AnthropicBeta{anthropic.AnthropicBetaAdvisorTool2026_03_01},
})
```

Reading from the top, the call goes through `client.Beta.Messages.New` and takes `anthropic.BetaMessageNewParams`, the beta forms of the method and its parameters. The `Betas` slice carries `anthropic.AnthropicBetaAdvisorTool2026_03_01`, the constant for this feature.

Inside `Tools`, the union member `OfAdvisorTool20260301` holds a pointer to `anthropic.BetaAdvisorTool20260301Param`. Its `Model` field is where the advisor is chosen. The struct therefore contains two fields called `Model`, and their positions determine which model plays which role.

Before choosing any other pair, the developer checks the ordering rule: the advisor model must be >= the executor model. The API answers an invalid pair with a 400 error.

The example contains no handler function and no follow-up request carrying a result. The advisor tool is server-side, so the Go client never builds a `tool_result` for it.